Bad timing hits a rowing club's results-archiving agent: a regatta PDF finishes saving during a click that fails on an outdated element reference. The developer wants to tuck the good news into the failure message's structured data.

The browser use tool (`browser_toolset_20260801`) doesn't allow that. `state_changes`, the array of side effects inside a `browser_state` block, must never go on a result with `is_error: true`, and error results carry no `browser_state` block at all. Answer the failed call with ordinary error text:

```json
{
  "type": "tool_result",
  "tool_use_id": "toolu_01D7FLrfh4GYq7yT1ULFeyMV",
  "toolset_name": "browser",
  "is_error": true,
  "content": "Error: ref_3 is stale or not found on the current page. Re-read the page to get fresh references."
}
```

Hold the `download_completed` entry in your executor, then report it once, on the next successful result.